On claude.ai and in the Claude apps, Claude Opus 5 runs with a system prompt, and its wording is public. A developer who has been chatting with Claude Opus 5 in one of those apps and wonders what prompt is in use there can look it up instead of guessing. Anthropic keeps it with the Claude Platform release notes, under system prompts, at https://platform.claude.com/docs/en/release-notes/system-prompts/overview#claude-opus-5.